Quality checks and security checks have a dedicated skill in the Mercado Pago integration toolkit for Claude Code, which is offered as a plugin in the Claude marketplace. Of the four skills that the toolkit's agent routes to, three deal with integration, webhooks and test setup, while the remaining one covers both kinds of check. The listing calls that fourth skill `mp-review`.